A travel-planning assistant saves each chat, including the model's reasoning, so travelers can resume days later. Resumed chats go through whichever of two company accounts has room, and the code rewrites the opening instructions on every turn to include the current itinerary. The team is migrating from Claude Haiku 4.5 to Claude Haiku 5.5.

Both habits need to change. The saved reasoning consists of thinking blocks, the Messages API content blocks that carry the model's thinking. With Claude Haiku 5.5, a stored conversation with thinking blocks must be replayed through the account that produced it, so the team records the account alongside each chat and routes accordingly.

Code that sends thinking blocks back must also keep the conversation append-only. That means `system`, `tools`, and earlier `messages` stay unchanged between requests, and new content goes at the end. The updated itinerary can travel in the newest user message.